Verisk Underwriting Intelligence is a plugin listed in the Claude marketplace. It brings select Verisk underwriting content, insights, workflows and functionality into Claude, and users reach that material through a conversational experience. The plugin carries two limits in its own description: it is available for authorized customers, and it covers a selection of Verisk's underwriting material, as the word "select" indicates.